An online marketplace wants a detailed written analysis of every seller's catalog once a week. Nobody reads the results until Monday, and the finance lead has asked the developer for a cost estimate before approving Claude Fable 5.2 for the work.

The base price of Claude Fable 5.2 is $8 per million input tokens and $40 per million output tokens, written as $8 / MTok and $40 / MTok. Suppose the weekly run sends 50 million input tokens and receives 5 million output tokens. Input costs $400 and output costs $200, for a total of $600.

Sending the same work through the Batch API cuts that in half. Batch requests get a 50% discount on both input and output, which brings the rates to $4 / MTok and $20 / MTok. The weekly run then costs $200 for input plus $100 for output, or $300.